**The agent has gone quiet: is it your turn?**

An agent that has stopped may be out of work until you respond. Claude Managed Agents (beta) signals this with an idle event that names each outstanding call, whether it lacks an approval decision or a custom tool result from your application. A webhook subscription can also notify the application when a session pauses for input. Sessions with async tools might not emit the idle event at all. On the stream, look for `session.status_idle` with `stop_reason.type` equal to `requires_action`, and read the IDs from `stop_reason.event_ids`.